Before approving a project, a product manager at a camping supply company wants to see what a shopping assistant actually does with a real-sounding request, and what one request costs, without anyone building a web page first.

The `shopping_agent_sdk` package in Anthropic's `anthropics/commerce-agents` repository includes a console for this. Run with no arguments, it opens a chat with the mock store. With `--once` and a message, it sends a single request:

```bash
python shopping-agent/runtime-agent-sdk/main.py                       # chat with the mock store
python shopping-agent/runtime-agent-sdk/main.py --once "a light tent for two under $250"
```

The console prints four things: the reply, each presentation payload (the data for a component an app would render) as JSON, the tools called, and the cost. The products come from the mock store, and the repository's companies, brands and products are fictional.